Suspend session deletion (`sessionRetentionHold`) carries a deadline for admins who run Claude Desktop on a third-party cloud and have the setting in use. According to Anthropic's Claude changelog entry of November 3, 2026, those admins need to act before 12 pm PT on December 17, 2026. If they do not, the idle sessions that the setting kept are deleted for good.